A trivia-night app sells custom question packs cheaply, so its developer treats 50 cents as the most that a pack can ever cost. A database rule refuses any recorded cost above that, and it just refused a 53.

The rule misreads how a session budget works in Claude Managed Agents (beta). The budget bounds new work and is not an exact stopping point. A session capped at `"50"` (50 cents) can pause with a `list_cost`, its spend at public list rates, of `"53"`. This is expected and is no billing error.

The model spend past the cap is at most one model request for each thread. Tool calls in that final response still run, and their web searches and running time count toward list cost too. The developer should relax the database rule and set `max_list_cost` below the true ceiling to leave that margin.